A travel-itinerary startup is retiring the old runtime setup its agents used. Some customer conversations still run on it, and the developer wants to freeze the setup without interrupting them.

Claude Managed Agents, a beta API, calls this setup an environment, the configuration a session points to through `environment_id`. There are two ways to retire one, and they have different conditions. Archiving makes the environment read-only while existing sessions continue. Deleting works only if no sessions reference the environment. In the Ruby SDK:

```ruby
# Read-only; existing sessions continue
client.beta.environments.archive(environment.id)

# Only if no sessions reference it
client.beta.environments.delete(environment.id)
```

Archiving fits the startup's case, since customers are still mid-conversation in sessions that use the old environment. Deleting suits an environment that nothing references, for example one created during an experiment and never used by a session.